**`tool_to_dict(tool)` or `tool.to_dict()`? Asking for a PR to anthropic-sdk-python.**

Write `tool.to_dict()`. The CLAUDE.md contributor guide for Anthropic's Python SDK says that a function with one clear primary argument, where that argument is an instance of one of the SDK's classes, is a method on that class. It uses this exact pair as its example, with `tool_to_dict(tool)` as the form to avoid.

Shared helpers follow similar thinking. When a helper is called only from classes that share a base class, it becomes a private method on that base.